**We're adding a second EFS workspace that reuses the bucket our first one writes to. New objects keep appearing, so the second workspace must be live on the bucket already. Safe to go?**

Not on that evidence. When you check an Enterprise Frontier Safeguards (EFS) setup on Claude Models on Google Cloud (Anthropic managed), you normally look for new objects under `safeguards-data/slab/` in your organization's folder of the bucket. If another workspace already sends data to that bucket, new objects don't show that the bucket selection took effect for the new workspace. Ask your Anthropic account team before sending real traffic to it. Until the selection takes effect, send only test requests with no sensitive data. EFS is in beta.